`CreateFile`, `ListFiles`, `GetFile` and `DeleteFile` are the IAM actions that govern file routes on Claude Platform on AWS, under the `aws-external-anthropic` prefix. `CreateFile` authorizes `POST /v1/files`, `ListFiles` authorizes `GET /v1/files`, and `DeleteFile` authorizes `DELETE /v1/files/{id}`. `GetFile` reaches two routes: metadata at `GET /v1/files/{id}` and the content download at `GET /v1/files/{id}/content`. Every one of these actions is a Data event in CloudTrail.